`Space`, held or tapped, starts Claude Code voice dictation only where the keypress would otherwise type into the prompt. In the transcript viewer, `Space` pages through the conversation. In vim mode outside INSERT, it is a command. To dictate outside INSERT, or to dictate in hold mode from the transcript viewer, rebind the dictation key to a modifier combination like `meta+k`.